Picking between a global endpoint and a regional one is a choice open to applications that call Claude through `bedrock-runtime` on Amazon Bedrock. The feature set on that route is incomplete, so a team should read the list of unsupported features before depending on one. That list and the route's model IDs are published at `https://platform.claude.com/docs/en/build-with-claude/claude-on-amazon-bedrock-legacy.md`. The SDK client for these calls is named `AnthropicBedrock`.